# Reference card: what a new Inference hooks configuration starts with

An Owner who has just saved an endpoint for Inference hooks (Claude Enterprise only) inherits the values below. The endpoint is the AI security server that returns allow or deny verdicts. Nothing is sent to it by any switch until **Enforce verdicts** is on.

| Setting | Starting value | Effect |
| --- | --- | --- |
| **Mode** | **Allow the request** | Lets requests proceed when no verdict arrives |
| **Prompt verdict timeout (ms)** | 5,000ms | Accepts 1 to 10,000ms |
| **Check prompts and tool calls** | On | Sends each prompt to the server |
| **Validate tool calls** | On | Also sends tool calls and waits before they run |
| **Check files** (beta) | Off | Sends a file frame per covered file |
| **Send file content** | Off | Adds the whole file to file frames |

**Saving.** Selecting a **Mode** saves it immediately; a changed timeout waits for **Save changes**.

**Prompt timeout.** The field sits under **Check prompts and tool calls**, or under **Failure handling** if that switch is absent. It covers the whole exchange, and a late verdict counts as an unreachable server, so the right value is the lowest one that the server reliably meets.

**Tool calls.** **Validate tool calls** covers the tool calls in each of Claude's responses. With **Check prompts and tool calls** off, it displays as off and is locked.

**File bytes.** **Send file content** is available only while **Check files** is on. It includes the file where the upload route can send it, possibly with parts that the app doesn't show. Enable it only if the server needs the bytes and accepts request bodies up to 64 MiB, or lower **Largest file size (MB)** so that frames fit.